# Failed starts that can be repeated: a textbook view of self-hosted Claude Managed Agents upgrades

Starting a new release of self-hosted Claude Managed Agents happens in two phases. A migration first changes the database schema, and the servers start afterward. Each phase has its own record: the migration log for the schema change and the server log for what follows. On Docker Compose, both appear with one command, run in the directory that contains `docker-compose.yml`:

```bash
docker compose logs migrate cma-server
```

The general cure for a failed upgrade has three parts. The operator reads the logs, removes the cause, and starts the new release again. This works because the migration is safe to repeat. Two log messages show the pattern.

The first is `servers of another release are still running`. Here the migration was refused, and the database was left exactly as it was. The operator returns to the "Stop running work" step of the upgrade, repeats the procedure from there, and confirms that every server stops. Timing matters in one case: a server that didn't shut down cleanly still counts as running until 20 seconds have passed, so the operator waits that long.

The second contains `has invalid keys`, as in `'server' has invalid keys: {setting}`. It reports a mismatch between the configuration and the release, which has no setting of that name. The operator deletes the named setting and runs the same command again. On Kubernetes, such settings live in the server values file under `server.config`.